A concert-ticketing team's first message to its Claude Managed Agents session reads, in effect, "here is our venue API key, check tonight's seat counts." The developer figures the text scrolls away once the conversation moves on.

It doesn't. Prompts and messages are stored in the session's event history, returned by `events.list()`, and included in compaction summaries. A secret placed there is durably persisted and readable via the API for the life of the session. Moving the key to the system prompt has the same problem, so API keys belong in neither place.

Two routes avoid this. In a cloud environment, a vault `environment_variable` credential shows the agent's shell an opaque placeholder, with the real secret substituted at egress; self-hosted sandboxes don't support it yet. Otherwise, declare a custom tool, let your own process make the authenticated call on an allowed `agent.custom_tool_use`, and answer with `user.custom_tool_result`.